An operations analyst's meeting searches worked on Friday, yet on Monday the same request fails with a complaint about her credential, although she changed nothing. The response is `-32001 Invalid access token`.

She uses the partner-built Zoom plugin for Claude in Anthropic's knowledge-work-plugins repository, which connects to Zoom's hosted MCP server, a tool service for AI agents. The plugin's `zoom-mcp` skill gives this error three possible causes: the token is expired, it is malformed, or it is missing required scopes, which are the permissions granted to the token.

The listed fix is to refresh the OAuth token and verify the MCP-specific scopes. The second step deserves attention because the Zoom MCP scope set is not the same as the older broad REST scopes. For her searches with `search_meetings`, the scope to check is `meeting:read:search`.